Popcorn is a plugin listed in the Claude marketplace at claude.com/marketplace/plugins/popcorn-mcp. It links a user's phone number to Claude so that calls can be placed on that user's behalf. The listing sums up the plugin in one line, "Connect your phone number to Claude and make calls," and offers an "Add to Claude" link.